**I'm modeling my help desk prompt on Anthropic's IT support example for Claude. What comes first, the articles or the instructions?**

The role comes first. Anthropic's prompt for grounding answers in retrieved content starts with a sentence that links Claude to the knowledge base, continues with the entries, and then states the rule for using them:

```text
You're our IT Support AI that draws on knowledge base data. Here are entries from your knowledge base:

<kb>
  ...entries...
</kb>

When helping users, always check the knowledge base first.
```

The opening line names both the job (IT support) and the material Claude works from (knowledge base data). The "check first" rule sits directly after the closing `</kb>` tag, and the required reply format follows it. All of these parts appear in a single user message.